**Testing prompts in the MCP Inspector**

The MCP Inspector can test the prompts that an MCP server defines, meaning the pre-built instructions the server returns as messages. A developer navigates to the Prompts section, selects a prompt and supplies any required parameters. The Inspector then displays the generated messages that would be sent to Claude. For a prompt named "format" with `doc_id` set to outlook.pdf, the Get Prompt result shows one message with the role "user".